**How do I cancel Claude on an iPhone?**

*Subscribed in the iOS app. Steps to cancel?*

For a Pro, Max, or Ultra plan that you bought through Claude for iOS, do this in the app:

1. Open the side menu.
2. Tap the gear or your initials at the bottom.
3. Tap "Billing."
4. Select "Manage subscription."
5. Follow the prompts for cancellation.

You can do this at any time, but complete it at least 24 hours before your next billing date if you want to avoid being charged for the next period. The cancellation takes effect when the current billing period ends, and your paid plan works until then.